**Removing `/media/alex` or `/run/media/alex/USB/build` in Claude Code**

Target `/run/media/alex/USB/build` with a recursive `rm` or a `/*` removal, and Claude Code matches it to `/run/media/<user>/<drive>/<name>`. The shorter shapes `/run/media/<user>/<drive>`, `/run/media/<user>` and `/run/media` are matched as well. Likewise `/media/alex` fits `/media/<user>`, with `/media/<user>/<drive>` and `/media/<user>/<drive>/<name>` also on the list. A placeholder always represents one segment of the path. A match on macOS, Linux or WSL brings up the mounted drive prompt, whose reason is `Dangerous rm operation on mounted drive path: <path>`.